**Handling poor performance and client priorities in a review**

"If performance was bad, address it directly — don't hide or spin" is one piece of guidance for advisors heading into a review meeting. Two others accompany it: read the notes from the previous meeting so that the client is familiar beforehand, and open with the client's concerns instead of the advisor's preferred topics. All three appear in the Important Notes of the `client-review` skill, part of the meeting-prep-agent plugin in Anthropic's anthropics/financial-services GitHub repository.